Access tokens for a crowdfunding site's campaign helper live in a config file. Whenever one has to be replaced, a developer edits the file and redeploys. The helper runs on Claude Managed Agents, which has a resource made for this job: the vault.

A vault holds credentials. The developer creates a vault and adds each credential to it. When a token has to change, she rotates that credential instead of editing a file. Vaults also support OAuth refresh, which is relevant to the services that the helper signs in to through OAuth. A vault that has served its purpose can be archived.

Vaults are one of the four architectural pieces of Claude Managed Agents. The other three are agents, sessions and environments, so credential storage has its own place in the design.